# Glossary: credential scope in the Anthropic Terraform provider

These terms describe how the provider relates credentials to workspaces on the Claude API.

**Workspace pin.** The optional `workspace_id` argument, written beside the required `organization_id`:

```hcl
provider "anthropic" {
  organization_id = "00000000-0000-0000-0000-000000000000"
  workspace_id    = "wrkspc_00000000000000000000000"
}
```

For most credentials it verifies the workspace without choosing it, and the provider stops if the credential acts elsewhere. Copy the value from Workspaces in the Claude Console.

**Login.** A credential from signing in. Unless `org:admin` is its sole OAuth scope, it acts in the workspace picked at sign-in, falling back to the organization's default workspace.

**Federation profile.** Unless `org:admin` is its sole scope, it acts in its federation rule's workspace. When the rule covers more than one workspace or all of them, the profile file's own `workspace_id` setting decides, not the provider block's.

**Organization-level credential.** An Admin API key, or a federation or login token holding only `org:admin`. A block using one cannot set `workspace_id`.

**Organization-scoped key.** A personal or service account key scoped to the organization rather than one workspace. It is treated as organization-level while the block omits `workspace_id`. With the argument present, the key acts in the named workspace and can also manage the organization resources that accept it; if it cannot use that workspace, the provider errors.

**`org:admin`-only token.** As a login, it has no tie to any workspace. As a federation token, it does have one, yet that workspace cannot be pinned through `workspace_id`. Managing organization webhooks with such a federation token requires its workspace to be the organization's default workspace.